The notice “You have view-only access here” comes with a restriction in Claude Platform's Verification Portal: you get no **Link account** button. Switching to a different organization to find the button is a mistake, since you can't move the link afterward. Ask an admin of all the organizations linked to yours in the portal to link the cloud account, or contact Anthropic support.